A Java developer on a library-catalog assistant wants a dedicated branch for a Claude API error that appears in the logs. They guess an import path by copying the one that worked for `com.anthropic.models.EnforcedSpendLimitReachedException`, and the build fails.

Each Claude API error code, the value in `error.details.error_code`, has an SDK class or constant named after it. Classes for different codes might sit in different namespaces, though, so one working import doesn't predict the next. To locate a class, search the SDK's source code for its name.

Two references help with knowing what to look for. A method's doc comment lists the class or constant for each code that the method can return, which shows the branches that a given call might need. The `ErrorDetails` type in the API reference gives the full list of codes. These classes require the latest SDK version, and the new branch goes before any broader one.